# Signals and patent records in a freedom-to-operate triage

Anthropic's ip-legal plugin, in the claude-for-legal repository, includes `fto-triage`, a skill for a first look at potentially blocking patents rather than a freedom-to-operate opinion. It separates two kinds of material: signals, which hint at a patent concern, and patents, which get a full record.

Signals are optional. If they are available and the user allows it, Claude is to sweep four of them. The first is competitor patent filings around the product area. The second is known targeting of the technology class by NPEs (non-practicing entities), for example network-coding NPEs in the Eastern District of Texas, Delaware or the Western District of Texas. The third is standards-essential declarations at IEEE, ETSI or 3GPP, if the product touches a relevant standard. The fourth is reported litigation, found through CourtListener/RECAP, Unified Patents or Lex Machina. None replaces a search. Each is a reason to look harder, and the output marks it as a signal, not as an identified patent.

A relevant patent, whether found or supplied, is recorded with its number (plus application number if different), jurisdiction, title, assignee, inventors, priority and issue dates, expiration date, and maintenance fee or in-force status. The record also holds the counts of independent and dependent claims, the independent claims as issued along with relevant amended claims from post-grant proceedings, related proceedings (IPRs, PGRs, reexaminations, litigation history, PTAB outcomes), and file wrapper highlights such as prosecution disclaimers, narrowing amendments and statements about scope.

Expiration comes from USPTO PAIR, PatentCenter or the foreign equivalent, with checks for term adjustments, term extensions and terminal disclaimers. According to the skill, a US patent that has failed a 3.5-, 7.5- or 11.5-year maintenance fee is expired and not a bar.